**Annotated trace: five bash tool calls as the audit log saw them**

The illustrative trace below comes from an application that runs commands requested through Claude's bash tool (`bash_20250124`). Every command passes through one wrapper, which writes an entry before execution and a second entry with the output after completion.

```text
1  before: cd /tmp
   after:  (empty)
2  before: echo 'Hello' > test.txt
   after:  (empty)
3  before: cat test.txt
   after:  Hello
4  before: nonexistentcommand
   after:  bash: nonexistentcommand: command not found
5  before: (a command that waits for input)
```

**Calls 1 to 3** show why the application keeps a single bash process alive. Call 3 uses a relative path and still finds `test.txt`, since the directory chosen in call 1 remains in effect. Environment variables persist between commands in the same way.

**Call 4** names a command that doesn't exist. The application forwards the shell's message as the `content` of a `tool_result` and sets `is_error` to `true`:

```json
{
  "type": "tool_result",
  "tool_use_id": "toolu_01A09q90qw90lq917835lq9",
  "content": "bash: nonexistentcommand: command not found",
  "is_error": true
}
```

A permission problem is reported identically, with text such as `bash: /root/sensitive-file: Permission denied` as the content.

**Call 5** has a "before" entry and no "after" entry, because the command never completed. Had the wrapper logged only on completion, this call would be missing from the trail. Recording first is what preserves evidence of a command that hangs or breaks the session.